**Q: I assumed I'd paste my access token next to the MCP server URL when creating a Claude Managed Agents agent in Go. Which field on the server entry takes it?**

The token doesn't belong there. In Claude Managed Agents, the agent's MCP (Model Context Protocol) server declaration, the `MCPServers` field of `anthropic.BetaAgentNewParams` in the Go SDK, carries the server's `Name` and `URL` and no authentication.

Credentials go in a vault, a separate object that stores them. Create one with `client.Beta.Vaults.New`, add a credential with `client.Beta.Vaults.Credentials.New`, and then attach the vault when you start a session by setting `VaultIDs: []string{vault.ID}` in `anthropic.BetaSessionNewParams`. All of these calls are in the Go SDK's beta namespace.